A team running workloads on Google Kubernetes Engine (GKE) may want only the nodes of a single Google Cloud project to obtain Claude API access tokens through Workload Identity Federation (WIF). For identity tokens fetched from the metadata server with `format=full`, the Anthropic federation rule can compare the project ID in the token's claims against a fixed value. The mechanism is a `condition` added to the rule, with the team's own project ID in place of `my-project`:

```text
claims.google.compute_engine.project_id == "my-project"
```